**Q: The research subagent in /pre-meeting gets the topic but no client details, right? What else is passed along?**

Right. In the /pre-meeting skill of Claude for Financial Advisors, the dispatch to the `claude-for-financial-advisors:research-read` subagent gives each topic as the subject alone, in plain words, with no household or account name, holding, balance, age or anything else about the client. It also carries the platform's name, every tool name found for it exactly as written, and any content type, collection, author or period the advisor asked for. When more than one connection turns up, such as a production and a sandbox connector, Claude hands over one connection's tools: the one the advisor names, otherwise the first it found. It says in chat which one.